A system reminder is a message that Claude Code adds to the conversation so that Claude has more context. Claude Code does this in its role as the harness, meaning the tools, context management, and execution environment around the model. You never send a system reminder yourself. Claude Code inserts them while a session runs, for example at the start of the session or when a hook returns text, and Claude reads them alongside your messages.